**Q: At what point does Claude Managed Agents check my web tool domain lists? I'd like to know which API calls need error handling for a malformed one.**

Four kinds of request validate the `allowed_domains` and `blocked_domains` lists on `web_search` and `web_fetch`: agent create, agent update, session create and session update. The two session requests run the check when they supply `tools`. Breaking a domain list rule on any of them returns a 400 `invalid_request_error`. Typical causes are an empty list, a duplicate, an IP address, or `https://example.com` written where the plain hostname `example.com` belongs.

One later check exists too. A session re-checks the configuration when it first initializes the tool, and if a previously accepted setting is no longer valid, it emits `session.error` and goes `idle` without retrying.